**Where a new user should start**

A clinic receptionist has just begun using Claude Chat for appointment reminder wording and staff schedules. A colleague told her she must tune the settings first, and she has no idea which level to pick.

She can begin without changing anything. The effort setting, which controls how thoroughly Claude works through a task before answering, comes at a default level in Claude Chat and Cowork. That default is the recommended balance for everyday work. It weighs thoroughness against speed and usage, and it works well for most tasks.

No single balance suits every job, though, which is why effort is adjustable. She can raise it on tasks she decides deserve more work, such as a complicated schedule, and lower it on those that do not, spending less of her usage limit there.